**Getting servers from two groups at once in Claude Desktop 3P**

Picture someone in two groups. One group's policy selects a wiki server and turns Code off; the other's selects a tickets server and sets a token limit. That person ends up with the wiki server, the tickets server, no Code, and the token limit. Both servers arrive because the Enterprise Admin Console combines the managed MCP server selections of all of a user's permission policies, instead of taking only the highest-ranked policy's choice as it does for most settings.